**Why a scheduled Sentry triage session stalls or can't reach Sentry**

Scheduled runs have no one to answer a confirmation, so a tool with `permission_policy` set to `always_ask` parks the session until it is returned to `always_allow` and the deployment is re-pinned. An environment whose `networking` lacks `allow_mcp_servers: true` produces `mcp_egress_blocked_error`. Approving without **Inspect Issues & Events** and **Seer**, or an organization refusing user-bound OAuth tokens, yields a Sentry 403 in a tool result. An absent `mcp_toolset`, an `mcp_server_name` that differs from the `mcp_servers` entry, or Console-disabled tools leave Sentry uncalled. Anthropic's Sentry triage quickstart lists these likely causes in its skill.md.